A developer at a sports analytics company chose the team's bucket in the first storage dropdown, left the second one empty, and clicked save. The Claude Console rejected the change.

Enterprise Frontier Safeguards (EFS, in beta) on Claude Models on Google Cloud (Anthropic managed) has two storage settings, and both need a value. Select your bucket under **Sealed Safety Data storage**, then select that same bucket under **Safety Case and Transcript storage**. Leaving the second setting without a bucket is what makes the save fail.

The choice sticks: after a bucket is saved under **Safety Case and Transcript storage**, the setting can't be cleared while the workspace remains on EFS. If the Claude Console doesn't display that setting at all, don't save yet. Contact your Anthropic account team first.